# Lecture notes: trusting a transport you do not operate

MCP tunnels on Claude Platform, a research preview that links a workspace to private Model Context Protocol (MCP) servers, send their traffic over Cloudflare's network. That raises two separate questions: what can Cloudflare see, and what does it promise?

**Visibility.** Request and response payloads are closed to Cloudflare. Inner TLS begins at Anthropic's back end and ends at the proxy, the Anthropic routing component that runs in your network, and you alone hold the certificate that terminates it. Any other network intermediary is shut out in the same way. Connection metadata is the exception, since Cloudflare does receive it.

One might ask whether a half-configured tunnel could send a payload unencrypted. It cannot, because Anthropic makes no connection to a tunnel that lacks a registered CA certificate. Payloads are therefore encrypted every time they cross Cloudflare's network.

**The neighboring layers.** Inner TLS answers only the inspection threat. Two independent layers address others:

1. Outer mTLS, with IP validation, runs between Anthropic and the transport provider. Its target is an unauthorized client trying to reach the tunnel.
2. OAuth on each MCP server handles traffic that the tunnel has already authenticated but that has no authorization to use the server's tools.

**Availability.** Encryption says nothing about whether the path stays up. Cloudflare offers no availability commitment for the underlying transport. Anthropic, for its part, supplies the preview "as-is", without uptime, support or continuity commitments, and can alter or end MCP tunnels at any time.

**Discussion prompt.** For each of the three layers, name the threat left open if that layer alone were missing.